**Requests with `Claude/<app version>` in the User-Agent**

A web request whose browser-style `User-Agent` header includes `Claude/<app version>` matches what Claude Desktop sends when Claude reads a URL in the Claude tab of a third-party (3P) deployment. Such a request originates on the user's device, from the app's main process. Claude chose the address and nothing else, because the model has no way to add headers, a body, or credentials. The built-in tool that retrieves a specific URL this way is Web Fetch.